OpenTelemetry support in the Anthropic Go SDK begins with the application registering a tracer provider. From then on, every request that the SDK sends produces a span, which is the record of one operation in a trace. Those spans can be forwarded to the observability platform that your team uses. Registering the provider is the application's job, and emitting the spans is the SDK's.